A hobbyist wants to try a memory-enabled agent on a freshly wiped laptop and would rather not set up a Python environment on it. For the docker-memory demo in Anthropic's claude-quickstarts repository, he doesn't need to: the host needs no Python, because the SDK lives in the container image.

What the host does need is Docker, `jq`, and the `ant` CLI at version 2.0 or later, plus an org credential. He can either log in once or export an API key in his shell:

```sh
brew install anthropics/tap/ant
ant auth login    # once; or export ANTHROPIC_API_KEY in your shell
```

With those in place, he can change into `managed-agents/self-hosted-sandboxes/docker-memory` and either follow the manual steps or run `claude "help me set up and run this self-hosted sandbox memory demo"`.